**Q: I've rolled out plenty of chat assistants. Why does Blank Metal treat Claude Cowork as an operating layer and not one more chat box?**

Elli Rader, Blank Metal's Chief Revenue Officer, said of Cowork that "it isn't just a chat window, it's a workspace," and gave three reasons. Connectors to Salesforce, Slack and M365 let Claude operate inside actual business workflows. Skills let solutions be packaged and shared org-wide. The Excel and PowerPoint add-ins meet people inside tools they already use. These reasons trace back to the question she said the firm keeps returning to: whether the model can operate inside the workflows people already live in, or whether it creates another context switch.